Sandboxed sessions in Claude Code gained an extra check in version 2.1.349, released December 16, 2026. It applied if your shell read a startup file like `.zshenv` for every command. Under that condition, the session asked before a Bash command that set a variable ran outside the sandbox. In `claude -p`, it refused such a command instead of asking.